Ownership & Accountability is the competency that the job-post-builder skill in Anthropic's small-business plugin uses to illustrate scoring anchors, the descriptions of what each interview score looks like. A 5 proactively identified a problem no one asked them to solve, drove it to resolution and documented learnings for the team. A 3 followed through on assigned work reliably and flagged risks early, but didn't typically expand scope independently. A 1 waited for direction and gave examples that were vague about their personal contribution versus the team's.